**Q: I'm new to this. How could one agent get at company documents and tools all by itself? Is there an example somewhere?**

Yes. Anthropic's guide to building effective AI agents illustrates a single-agent system with a hypothetical research agent. That agent is configured with the Model Context Protocol (MCP), which connects it to various systems, including content repositories, business tools and development environments. With those connections, one agent can take on a relatively complex task by using multiple tools. In the example, an employee asks the agent to research remote work productivity tools that engineering teams are adopting and to check whether any correlate with internal productivity metrics. The agent reaches both a web search tool and a SQL database tool through MCP.